**How many prompt pieces does a Haiku coding agent need for the advisor?**

*Timing text, advice-handling text, special Haiku text: am I assembling three things?*

Just one. For a Claude Haiku 4.5 executor on predominantly coding or write-task work, Anthropic's Haiku coding block for the Claude API's advisor tool (beta) is a single system prompt block. It already covers when the executor should call the stronger advisor model and how to treat the advice, so it replaces the standard timing and advice blocks. It closes with two further instructions, one for questions where no file is touched and one mandatory checkpoint:

```text
Call advisor for design, architecture, and risk questions where you won't touch a file. If your response would be analysis or a recommendation with no other tool calls, call advisor first -- that judgment call is exactly where a second opinion is highest-value.

Hard rule: your first write_file, edit_file, or state-changing bash call on a task must be preceded by an advisor call in the same or an earlier turn. Read-only orientation commands (ls, cat, grep, find) are not state-changing. This is a checkpoint, not a difficulty judgment. It applies to one-line edits too.
```

Avoid it on retrieval-heavy workloads, where it costs accuracy.